**Q: My coding agent set up the claude-api skill's eval scaffold, and the very first run died with exit code 2. I assume that's a bug. Should I tell the agent to force its way past it?**

It's expected behavior. `runner-scaffold.mjs` has a harness-integrity gate, a check that the runner files match a version you approved, and the first run exits 2 until the scaffold has been run once with `--approve-harness`. That approval belongs to you, the human user, so the coding agent should not pass the flag on your behalf. Run the scaffold yourself one time, using `node` or `bun`, with `--approve-harness` added. Doing so records a sha that the gate uses to detect later changes.